A cloud administrator at a logistics company has created a new storage bucket and needs one region of a Google Cloud project to use it for Claude. His worry is the other regions: he doesn't want to resend their settings or disturb them by accident.

"Update Google-Managed Project Data Controls", an endpoint in the Claude API's beta Organization API, handles the change:

```
POST /v1/organizations/providers/google/projects/{project_number}/data_controls
```

A project's data controls cover its encryption keys and storage buckets for Claude on Google Cloud's Agent Platform. This POST can turn a control on or off, or change the key or bucket set for a region. He fills in `{project_number}` and includes only the region whose bucket is changing. Any controls and regions that the request leaves out stay as they are, so the remaining regions keep their existing settings.